# What stays the same when Claude SDKs move to API version `2026-10-21`

An upgrade estimate gets more accurate when it also lists the work that can be skipped. Each item below is unchanged in the Claude API SDK releases for version `2026-10-21`, and each is paired with the nearby thing that does change.

**PHP enum arguments.** In v1, a call such as `CodeExecutionTool20250825::with(allowedCallers: [AllowedCaller::DIRECT])` is still valid, and setters like `withAllowedCallers()` still take a case or its value. The difference appears when you read the property: v1 holds the case's value, as the property types declare, where older versions held the case you passed.

**PHP traffic.** The SDK sends identical JSON, and the objects it builds from responses are as they were. Only code that sets a property with a case and later compares the read-back with that case needs an edit.

**The Java `AnthropicBackend` URL.** The value is the same as in v2. The method name is not, because `getBaseUrl()` is removed and `baseUrl()` takes its place.

**The return type of Java's `HttpRequest.baseUrl()`.** It is a `String` before and after. In v2 it could be `null` for a request built with no base URL, and now it never is. Requests created by the SDK had a base URL already.

**The license of older releases.** Versions that predate the `2026-10-21` releases stay under the MIT License. The first `2026-10-21` versions of the SDKs and the `ant` CLI, and later ones, use the Apache License, Version 2.0. That switch needs no code change, only an updated entry if you track dependency licenses.